**Team chat log: long translations with Resumable Messages turned on**

**Priya:** I enabled Resumable Messages on our streaming Messages API calls for book-chapter translation. What changes in the recovery code?

**Tom:** Remember it's in beta. Its special steps only apply to requests that enable it, and they cover two cases. One is a stream that reaches `max_tokens` or the server timeout. The other is a stream that fails on a request that sent a resumption token.

**Priya:** Chapter 7 just ran into `max_tokens`. No exception was raised on my side.

**Tom:** With the feature enabled, that stream ends with a stop reason. Inspect the `message_delta` event near the end of the stream. If there's a resumption token in it, you can resume the stream.

**Priya:** And if there's no token?

**Tom:** Then the condition for resuming isn't met, so check for the token in code instead of assuming it's there.

**Priya:** Is the server timeout handled the same way?

**Tom:** Mostly. The stream ends with a stop reason, and a resumption token in `message_delta` lets you resume. There are cases where the server timeout produces a `timeout_error` instead, so write a branch for that outcome too.

**Priya:** New problem. I sent the request with the token for chapter 7 and its stream failed partway. Do I need a different token?

**Tom:** No. Send that request again with the same token.

**Priya:** So I should keep the request and its token around until the resumed stream finishes.

**Tom:** Yes, you need both for the retry.